Anthropic asks for more in a SPIFFE token than the JWT-SVID spec does. Two claims that the spec leaves optional are mandatory for Workload Identity Federation with the Claude API, so whichever SPIFFE implementation you run has to be set up to emit them. They are `iss` and `iat`. On SPIRE, the reference implementation, no setting is needed for `iat` because it is added automatically, while `iss` takes its value from the server's `jwt_issuer` setting.